Each request that Claude Code makes to Claude Platform on AWS carries an `anthropic-workspace-id` header, filled from the required variable `ANTHROPIC_AWS_WORKSPACE_ID`. That variable is one of three to set when moving Claude Code off the default Anthropic API and onto this provider. The others are `AWS_REGION` and the switch `CLAUDE_CODE_USE_ANTHROPIC_AWS`:

```bash
export CLAUDE_CODE_USE_ANTHROPIC_AWS=1
export ANTHROPIC_AWS_WORKSPACE_ID=wrkspc_01ABCDEFGHIJKLMN
export AWS_REGION=us-east-1
```

The workspace ID shown is only a sample, and your own ID belongs in its place.